Once a rubric error is fixed, the old baseline grades are stale, but the transcripts that the Claude-powered app produced remain usable. Handing those saved transcripts back to the judge yields corrected scores with no new requests to the model being evaluated. The same holds when the mistake was in an expected value. `/claude-api hillclimb`, the workflow for iterating against a fixed eval, describes this as re-grading the baseline in place and schedules it ahead of the first hill-climbing round.